**Q: I'm new to agent security. How does Anthropic's Earnings Reviewer template handle documents that come from outside, like call transcripts?**

It classes them as untrusted. The Earnings Reviewer managed-agent template in the `anthropics/financial-services` repository treats both earnings transcripts and press releases as untrusted input and splits the work into three isolated tiers. The first tier, `transcript-reader`, is the one that touches those documents. The second is `model-updater` together with the Orchestrator, and it holds the read-only FactSet and Daloopa data connectors. The third is `note-writer`, which holds the `Write` tool. Each tier has its own tool list, so the worker that reads transcripts and press releases has neither connectors nor write access, and the other two tiers do not touch the untrusted documents.